Three questions locate a credential failure on the Claude Compliance API, and each one leads to a status code. First, was a Compliance Access Key (`sk-ant-api01-...`) or Admin API key (`sk-ant-admin01-...`) sent at all? If not, or if the key was some other type, expect 404 (Request not authenticated), except from the organization settings and Security posture endpoints. Second, does that key authenticate? One that doesn't receives 401 Unauthorized. Third, does the authenticated key hold a scope the endpoint accepts? When it lacks one, the answer is 403 Forbidden.